# Design note: latency plan for a Claude API coding assistant

**Context.** The product has an interactive chat with long, tool-heavy sessions and an overnight summarization job. Each is considered separately.

**Overnight job: out of scope.** Nobody waits on its results, so latency work doesn't apply. It moves to cost optimization (`cost-optimize`) and Batch Processing.

**Conversation upload: message threads deferred.** Sessions grow long, and the full conversation is uploaded to the Claude API on every call. Message threads address that pattern as a layer on top of prompt caching. They don't fit code that rewrites history or workloads that need context editing or compaction, and our longest sessions depend on compaction. The one-call title generator is also a poor fit. We will trial threads only on multi-call sessions that leave history untouched and need neither feature.

**Tool time between model calls: proceed.** File reads and searches are independent and read-only. They will run concurrently, begin as each tool call finishes streaming, have repeats cached and carry timeouts. The custom build tool takes minutes and is our candidate for async tools; it writes files, so safe handling of its output needs review first. File edits have side effects and an order, so they stay sequential. Near-instant tools are left alone.

**Slow outliers: diagnose first.** A few tasks run far longer than the others, and no lever is chosen until logs show the cause. The mapping we will apply:

- Long work calls for limits and signals.
- Variance calls for hedged requests, meaning a second attempt at a deadline.
- Stalls call for retry settings, rate-limit headroom and compaction moved off the user's path.

**Acceptance.** A change ships when our eval shows quality held and a same-run comparison with the current setup shows a shorter wait.